**`web_fetch_tool_result` in the Claude Messages API**

`web_fetch_tool_result` is a content block type that can appear in the `content` array of a response from `POST /v1/messages`. It carries a `tool_use_id` string and a `content` field with two possible shapes. An error has `type: "web_fetch_tool_result_error"` and an `error_code`. A success has `type: "web_fetch_result"` and three data fields: the fetched `url`, `retrieved_at` (an ISO 8601 timestamp for when the content was retrieved, or null), and a nested `content` field holding a `document` block.